**How much planning time does the full problem-selection workflow in the bio-research plugin ask for, and what do I have when it's over?**

In its closing invitation, the Skill 9 Meta-Framework of the scientific-problem-selection skill, in Anthropic's knowledge-work-plugins repository, describes about 2 weeks of intensive planning. It acknowledges that the complete workflow is substantial and says each step builds on the last. Beyond the planning time, it names four results: comprehensive documentation, clear decision criteria, communication materials, and living documents for ongoing guidance. The communication materials include a 3-slide presentation, a 1-page summary and an elevator pitch. The living documents are the ones you keep updating or consulting once the project is under way.